Setting a `/goal` in Claude Code keeps Claude starting new turns toward your condition, but it doesn't change your permission mode. In Manual mode, Claude still asks before any tool call that your settings don't already allow, such as the test command needed for this goal:

```text
/goal all tests in test/auth pass and the lint step is clean
```

To let goal turns run unattended, run `/goal` in auto mode, which approves tool calls within a turn.